**Q: A coworker told me that if I ask Coefficient SuperAgent to share a chart, it fires it off to Slack immediately with no check. True? Also, can it handle analyses we repeat?**

The first part isn't true. Coefficient SuperAgent, a data agent available in the Claude marketplace, can share an answer or a chart in Slack or by email, but Claude asks you to confirm first. For recurring work, SuperAgent has Playbooks: you can run your team's Playbooks for the work you repeat. Both features show up in its tool list, which includes `coeff_run_playbook` and `coeff_send`.